The developer of a record shop's vinyl-grading assistant wants to create a second workspace. He searches his inbox for an invitation, then tries entering the contact address that was used during setup as a login.

The shop uses Claude Models on Google Cloud (Anthropic managed), where an email address can't sign anyone in to the Anthropic organization. The way in starts at Google: open the Claude page in the Google Cloud console and click **Open Claude Console**. Google Cloud IAM decides who may pass, and among the three predefined roles only `roles/claude.admin` (Claude Admin), granted on the project, opens the Claude Console. If he holds `roles/claude.user` or `roles/claude.viewer`, someone who can change the project's IAM policy grants him the admin role:

```bash
gcloud projects add-iam-policy-binding my-project-id \
  --member="user:you@example.com" \
  --role="roles/claude.admin"
```